Mei ran `claude plugin validate .` on her Claude Code plugin, saw it pass, and shared it with her team. Nobody gets diagnostics for the language she configured, and she can't see why a validated plugin would do nothing.

The validate command doesn't catch mistakes in `.lsp.json`, the file that declares a plugin's LSP servers for diagnostics and code navigation. An invalid file passes. The real check is to load the plugin and open the **Errors** tab in `/plugin`. If any entry is invalid, the tab shows:

```
Invalid LSP server config for ".lsp.json"
```

Claude Code then skips the file, so one bad entry takes the other servers declared there out with it. Mei can compare each entry with the format rules, for example that `extensionToLanguage` has at least one extension and that each starts with `.`.